**My understanding is that Claude Code's accept edits mode covers file edits only, and every shell command still asks me first. Right?**

Not quite. Along with file edits, the `acceptEdits` permission mode auto-approves seven common filesystem Bash commands: `mkdir`, `touch`, `rm`, `rmdir`, `mv`, `cp`, and `sed`. Note that `rm` and `rmdir` are on that list, so Claude can delete files without asking.

The approval has the same boundary as file edits: the paths must be inside your working directory or a directory listed in `additionalDirectories`. Even within that scope, Claude Code can still prompt for writes to protected paths and for `rm` or `rmdir` commands it recognizes as critical-path removals.